The logs of a chess-coaching app show that the first request to the Claude API succeeds and Claude asks to run the position-analysis tool. The follow-up request, which carries the tool's output, fails. The developer's error handler needs to recognize this failure.

It arrives as HTTP status 400 with the error type `invalid_request_error`, and the message contains:

```
`thinking` or `redacted_thinking` blocks in the latest assistant message cannot be modified
```

This error can appear when a conversation is continued after a tool call. It means the application altered the assistant's thinking blocks, the content blocks of type `thinking` or `redacted_thinking`, before sending them back. To fix the request, the coaching app sends Claude's entire assistant message back unchanged and then appends its `tool_result`, the block holding the analysis tool's output.